`client.messages.create` in the Claude API's Python SDK accepts `thinking` and `tools` together, so one call turns on adaptive thinking and offers a tool:

```python
client = anthropic.Anthropic()

response = client.messages.create(
    model="claude-opus-5-6",
    max_tokens=16000,
    thinking={"type": "adaptive", "display": "summarized"},
    system=SYSTEM,
    tools=[get_record],
    messages=messages,
)
```

Here `SYSTEM` is a string holding the system prompt, `get_record` is a tool definition dict with `name`, `description` and `input_schema`, and `messages` is the conversation list. The `display` value `"summarized"` gives the thinking blocks in the response printable text.